Two colleagues at a consultancy disagree over what makes automated analysis dependable: one says the model does it all, the other says the surrounding setup does. Charlie Flanagan, Chief AI Officer of Balyasny Asset Management (BAM), divided the credit in an interview Anthropic published on September 17, 2026. In his account, Claude Fable 5 contributes the reasoning, synthesis and multi-step problem-solving. BAM's harness, the in-house system around the model, provides the workflow design, approved data and tool access, retrieval context, permissions, monitoring and human-review controls. His conclusion about his firm's work was: "Both are necessary for a production-quality result." He said this after describing a tax-loss harvesting analysis and a recurring central-bank analysis that agents carried out at BAM with human review.